Gabriel is a contract engineer who works in long bursts before a release. On his paid Claude plan he sometimes has to pause midway through the day and wait for his allowance to return. What stops him is the five-hour limit, which caps how much Claude can be used within a five-hour period that starts at the first message. Verified Ultra accounts don't have this five-hour limit, so a verified account on Claude's Ultra plan removes that particular pause. The exemption is stated for Ultra accounts that are verified, so Gabriel should check what verification involves before counting on it. It also concerns only the five-hour limit. Weekly limits, which reset once every week, are a separate type of usage limit on paid plans.